Tomasz opened a pull request from his coding session and now keeps a GitHub tab open, refreshing it every few minutes to see whether the tests passed.

The Code tab of the Claude Desktop app shows this beside the chat. After the pull request is opened, it appears in the **Changes** card of the session details panel together with the status of its CI checks. The **⋯** menu next to the pull request's title holds two options: **Auto-fix**, which has Claude fix failing checks, and **Merge when ready**, which has GitHub merge the pull request.

If Tomasz has the earlier Code tab layout, he clicks **CI** on the session's status bar once the session has a pull request. Monitoring needs the GitHub CLI (`gh`) installed and authenticated on his machine.